**Should my deploy script re-enable the Google Cloud services for Anthropic managed Claude on every run?**

There's no need. For Claude Models on Google Cloud (Anthropic managed), enabling the two services is a one-time step for each project:

```bash
gcloud services enable claude.googleapis.com \
  anthropic-managed-claude.cloudpartnerservices.goog \
  --project=my-project-id
```

Substitute your own project ID for `my-project-id`. If you'd rather click than type, the Claude page in the Google Cloud console and **APIs & Services** can both enable them.

To verify the state of a project, list what's enabled:

```bash
gcloud services list --enabled --project=my-project-id
```

Look for both `claude.googleapis.com` and `anthropic-managed-claude.cloudpartnerservices.goog` in the output. A new project needs the enable step done for itself.